**Large screenshots that triggered an error**

Noor, a front-end developer, shows Claude Code screenshots from her high-resolution monitor to explain layout bugs. On an early version, a big capture produced an API error about the size limit. She got into the habit of opening every screenshot in an image editor and shrinking it first.

Claude Code took over that step in version 1.0.28, released on June 24, 2025. From that release, it resized images before upload in order to prevent API size limit errors. Noor can give Claude Code the original screenshot and skip the editor.

If the error still shows up on one of her machines, the installed version is the first thing to check, because releases before 1.0.28 did not do this resizing:

```
claude --version
```